**Q: I checked my skill's references against quite a few government pages. What limits apply when I list those links for legal-builder-hub?**

The links go in `verified_against`, the `SKILL.md` frontmatter field that tells users where you verified your bundled references. The legal-builder-hub plugin in Anthropic's claude-for-legal repository accepts a list of at most 10 URLs, each at most 2,048 characters long. Every URL must use `https://` (or `http://`) and have a hostname, while the path is optional.

```yaml
verified_against:
  - https://www.ecfr.gov/current/title-16/part-312
```

Query strings and fragments are stripped before display, so users see each link without those parts.